A tool defined only to shape Claude's JSON output needs no function behind it. The values that Claude supplies when calling the tool are the data wanted, so the program reads them and executes nothing. In Python, that means scanning the blocks of `response.content` for type `"tool_use"` and the right tool name:

```python
for content in response.content:
    if content.type == "tool_use" and content.name == "print_entities":
        json_entities = content.input
        break
```

The extracted JSON ends up in `content.input`, the field that the April 2024 Claude Cookbook recipe on JSON extraction reads as its result.